Two hundred Claude.ai chats that had been excluded by a screener were reviewed manually in Anthropic's February 2026 research on AI collaboration skills. The screener dropped content such as greetings and pure chitchat, and the review indicated that such chats qualified for none of the AI fluency indicators. This result was Anthropic's reason for confidence that filtering left the relative rankings of observed behaviors unaffected in the AI Fluency Index.